**A redirect toward an internal address**

A link Claude clicks, or a redirect it triggers, can send the browser to a private network address or to the link-local cloud metadata address `169.254.169.254`, even when a URL policy is checking `navigate` calls. Stop this at the network. Deny private and link-local ranges in both IP versions, IPv4 and IPv6, and let DNS traffic reach only the resolver that the container uses. These entries go in the egress policy of the container running the browser for the browser toolset, which Anthropic's Python and TypeScript SDKs offer in beta.